**Q: My impression is that startups often point Claude Tag at small polish work that never makes the sprint. Does that match what they reported?**

It does. The Claude Tag guide for startups, dated November 13, 2026, drew on conversations with eight high-growth startups that use Claude Tag, the product that lets a team mention @Claude in Slack and hand it tasks. According to the guide, many of them used it for "light and delight" features or to remove papercuts, meaning small annoyances whose fixes are quick to review but would otherwise not get prioritized. The guide makes this point about its "Thread to PR" use case, in which Claude turns a Slack thread into a draft pull request.